`"type": ["string", "null"]` is a type list, and a list of this kind is how Claude structured outputs express a field that may be null. OpenAPI's `nullable` returns a 400 error. A schema that has `enum`, `const`, or `allOf` is written differently: it becomes one branch of an `anyOf`, with `{"type": "null"}` as the other.

```json
{ "anyOf": [{ "const": "refunded" }, { "type": "null" }] }
```

Both forms apply to JSON outputs and strict tools. Some rules and limits differ on Claude 5.5 and earlier models.